Suppose a Claude API integration written for Opus 4.8 never asked for thinking and so never got any, which is also how Opus 4.7 behaves. Changing only the model to Claude Opus 5 makes the same request run adaptive thinking, and Claude Opus 5.5, Claude Opus 5.6 and Claude Sonnet 5.6 respond the same way. The cause is the omitted `thinking` parameter: these four newer models treat leaving it out as equivalent to sending `{"type": "adaptive"}`.